The rivet-sdk skill belongs to the partner-built Zoom plugin for Claude, kept in Anthropic's knowledge-work-plugins repository on GitHub. Its source map, the file `references/source-map.md`, records the crawled documentation behind the skill. One part comes from developers.zoom.us: Zoom's Rivet JavaScript docs, with pages on getting started, authorization, APIs and events, configuration options, deployment and event shortcuts. The other part is a TypeDoc crawl of zoom.github.io/rivet-javascript. Both are listed as local raw docs under `tools/zoom-crawler/raw-docs/`.